A developer maintaining a code-review helper keeps a personal Claude API key exported in his shell. To run one command against the team's staging setup, he wrote a wrapper that clears the key, runs the `ant` CLI, and restores the key afterwards.

With the latest version of `ant`, the `--profile` flag makes that wrapper unnecessary. A profile is a named configuration file, and the flag that selects it does not follow the Anthropic SDK's normal credential precedence. API requests that use a profile passed with `--profile` ignore `ANTHROPIC_API_KEY`, `ANTHROPIC_AUTH_TOKEN` and `ANTHROPIC_BASE_URL`.

The environment variable `ANTHROPIC_PROFILE` ranks differently: in the normal order it comes third, below `ANTHROPIC_API_KEY` and `ANTHROPIC_AUTH_TOKEN`. He updates `ant` to the latest version, passes his staging profile's name with `--profile`, and leaves his exported key in place.